The build-dashboard skill in Anthropic's Data Analyst plugin sets its responsive breakpoint at `@media (max-width: 768px)`. At that width or narrower, the header and the filters stack vertically, the row of KPI cards becomes two equal columns, and the charts fall into a single column. The header and filter contents are also aligned to the start edge.

```css
@media (max-width: 768px) {
    .dashboard-header {
        flex-direction: column;
        align-items: flex-start;
    }

    .kpi-row {
        grid-template-columns: repeat(2, 1fr);
    }

    .chart-row {
        grid-template-columns: 1fr;
    }

    .filters {
        flex-direction: column;
        align-items: flex-start;
    }
}
```